An engineering manager at an agricultural equipment maker has submitted the application that the vendor of his team's Claude-based documentation assistant requested. His director asks when the answer will come and whether the team has anything to do meanwhile.

Both answers start on the application's page in the Verification Portal, Anthropic's site for applying to programs. During review of an Enterprise Frontier Safeguards (EFS, in beta) application, that page shows when to expect a decision, along with anything the applicant must answer or try again. Review can take several weeks, and Anthropic sends the decision by email.

The waiting period also has its own work. A company that plans to use EFS should prepare for the program requirements now, because meeting them can take time, and turning on EFS later involves confirming them. The manager checks the page for open items and starts on those requirements.